# How to prepare a remote machine for a Claude Desktop SSH session

A Claude Desktop SSH session runs Claude Code on a remote machine. Several parts of your local Claude Code setup stay on your computer, because Desktop doesn't copy them. Recreate them on the remote machine with these steps.

1. **Copy your personal skills.** Take the `~/.claude/skills/` folder from your computer and place it in `~/.claude/` on the remote machine.
2. **Move hooks and settings.** Copy the ones in your `~/.claude/settings.json` into the same file on the remote machine. Bring the hook scripts along, and edit the script paths in your hooks so that they point to the scripts' remote locations.
3. **Add MCP servers.** For servers defined in `~/.claude.json` or a project's `.mcp.json`, add them to the same file on the remote machine. Install the commands that those servers run on that machine too.
4. **Set up a Git credential.** Desktop connects with SSH agent forwarding off, so `git push` and other commands that need a credential must find one on the remote machine.
5. **Sign in if automation calls `claude`.** Desktop signs the session in with your Claude account, and the session needs no separate sign-in. That covers only the session itself. If a hook or script runs `claude`, or you plan to run `claude remote-control` yourself in a remote shell, sign in to Claude Code on the remote machine. This sign-in is saved there until you log out on that machine.
6. **Start a new session.** Do this after setting up skills, hooks, settings, MCP servers, or Git credentials.